Two checks decide whether a Claude Messages API request may end with an `assistant` message. First, the model has to belong to Claude 4.5 or an earlier generation. Second, it must not be retired on the platform in use, because all requests to a retired model fail. If the model is outside that group, as Claude Opus 5.6 is, the API answers with a 400 error, and the request should end with a `user` message instead. The trailing `assistant` message that these checks govern is called a prefill.